**Q: I'm a product manager with a rough problem statement and no spec yet. Is there a Claude product that can turn it into a proper requirements doc using files I already have?**

Claude Cowork fits this job. It can take a product problem statement and produce a structured PRD (product requirements document) with the open questions flagged. Cowork works from a folder of your own files, such as your organization's PRD template, a recent PRD whose depth you like, and any research notes on the problem. You point Cowork at that folder, ask it to interview you about the problem before drafting, and it writes the new PRD back into the same folder. Review the draft before sharing it, because Cowork fills gaps with reasonable guesses.